`dotnet add package Anthropic` adds the Anthropic C# SDK to a .NET project so that it can call the Claude API. In the quickstart, the command runs inside a console project named `ClaudeQuickstart`, created just before it. The request code replaces the contents of `Program.cs`, and `dotnet run` starts the program.

```bash
dotnet new console -n ClaudeQuickstart
cd ClaudeQuickstart
dotnet add package Anthropic
```